While reviewing a colleague's pull request, Amara finds a tool definition for the Claude Messages API that lists its permitted callers as the single string `"code_execution"`. She suspects that both the shape and the value are guesses.

The field in question is `allowed_callers`. It is optional on the text editor tools (`text_editor_20250124`, `text_editor_20250429` and `text_editor_20250728`), on `web_search_20250305` and on `web_fetch_20250910`. It takes an array, and only four values are allowed: `"direct"`, `"code_execution_20250825"`, `"code_execution_20260120"` and `"code_execution_20260521"`. Each code execution value carries a date suffix, so the bare `"code_execution"` is not one of them. Amara suggests an array of exact values for the entry in `tools`:

```json
{
  "type": "web_search_20250305",
  "name": "web_search",
  "allowed_callers": ["direct", "code_execution_20260521"]
}
```